**Q: Our medical writers saw the Claude Science pilot and now want Claude tools too. Should they wait until the pilot wraps up?**

They don't need to wait. Anthropic's Claude Science adoption roadmap says adjacent surfaces typically come online during the pilot phase, and it advises running them as parallel tracks rather than gating them on the Claude Science pilot.

The roadmap describes a pattern in who asks for what. Medical writing and regulatory groups watching the pilot ask for Claude Cowork and the Microsoft 365 add-ins for their document work. Scientific computing asks for Claude Code, for the production pipelines that sit downstream of the analysis.